The manager of a small recording studio approves every tool that goes on the shared computers. An engineer has asked to add a Claude plugin that answers questions about the studio's music software, and the manager wants to know who is behind it.

The plugin is Ableton Knowledge, and its Claude marketplace listing gives two relevant details. It is made by Ableton, and its developer tier is "Verified". The marketplace explains the tier this way: "Verified plugins come from developers whose identity Anthropic has verified."

That label speaks to who the developer is. The reliability of the answers is a separate matter on the same listing, which calls the plugin experimental and warns that results may be incomplete, outdated or incorrect. The manager can read "Verified" as confirmation that Anthropic has verified the identity of this plugin's developer.